**`MessageDisplay`**

`MessageDisplay` is a hook event in the TypeScript Claude Agent SDK, with no Python equivalent. The SDK calls the registered callback when an assistant message that contains text completes. Each such message triggers it once, with the full text of the message. The callback can reformat the text that is displayed without changing the transcript.